PR Steward is the Claude Ship agent that pushes fixes to GitHub pull requests. It works on failing checks, merge conflicts, and review comments, whether those comments come from human reviewers or from review bots such as Code Review, the Claude Ship agent that finds problems. Its fixes arrive as commits, and a fix can start another review. PR Steward is in public beta on Team and Enterprise plans, and it is designed not to approve or merge pull requests.